"When does my 90-day warranty expire?" cannot be answered without a purchase date. Claude Academy uses this question to show Claude, equipped with datetime tools through the Claude API, asking the user when they bought the item before working out the expiration. Noticing that more information is needed, and requesting it ahead of the calculation, is one of the abilities of an agent, where Claude decides its own steps toward a goal.